When a Jira Cloud search has to filter on a custom field rather than a built-in one like `priority`, the query can identify that field by name or by number. By name, the display name is wrapped in quotes. By number, it goes inside square brackets after `cf`. The JQL reference in the jira-api skill of Anthropic's `claude-tag-plugins` repository writes these two clause forms with placeholders as `"Custom Field Name"` and `cf[NNNNN]`.

```
"Custom Field Name" IS EMPTY
cf[NNNNN] IS EMPTY
```